Session running time and independent rounding explain why a sum over threads differs from the reported cost of a Claude Managed Agents (beta) multiagent session. Running time is counted in the session's figure on top of what the per-agent threads report, and each number is rounded separately. A cost report should not rebuild the total from thread values. The number to rely on is the session's own `usage.list_cost`.